**Claude Desktop after the move from Claude for Government Web**

Claude Desktop is the app where agency users work with Claude once they have moved off Claude for Government Web, the retired web app. It offers Chat, Cowork, and Code, and the agency's IT team deploys it. Users need the desktop app. The browser keeps only three jobs in Claude for Government: signing in, viewing one's account, and administering.